A compliance counsel at a mid-sized lender comes back from two weeks away and wants to know what regulators published in the meantime, without reading every speech and blog post.

The `reg-feed-watcher` skill does this job. It belongs to the regulatory-legal (Regulatory Counsel) plugin in the GitHub repository anthropics/claude-for-legal. It checks regulatory feeds and reports what is new since the last check. Results are filtered by her materiality threshold, meaning her own configured definition of what matters, and categorized by materiality tier.

The skill also accepts an optional `--since DATE` argument, shown in its argument hint:

```
argument-hint: "[optional: --since DATE]"
```

Like every output of the plugin, the digest she receives is a draft for attorney review and not a legal conclusion.